A car-parts catalog has an agent that confirms part numbers on the web. It keeps quoting two reseller sites with outdated listings, and a line in its instructions asking it to skip them is the team's only defense.

A self-hosted Claude Managed Agents server can enforce this in its settings file. It offers two lists for the web tools, `web_search` and `web_fetch`, and neither has a default value:

- `web_tools.blocked_domains` (`CMA_WEB_TOOLS__BLOCKED_DOMAINS`) names domains that no agent can read.
- `web_tools.allowed_domains` (`CMA_WEB_TOOLS__ALLOWED_DOMAINS`) names the only domains that agents can read.

Set one list or the other, never both. Since the catalog team wants the open web minus two sites, the blocklist fits. If the team later decides that only manufacturers' sites should count, it removes the blocklist and writes an allowlist in its place. Setting either list also changes the default of `web_tools.enabled` from `false` to `true`.